# Getting an action URL or an enrollment URL for a user profile in Python

Two kinds of URL can be created for a user profile with the Anthropic Python SDK, both in beta and both through POST requests. An action URL comes back as a `BetaUserProfileActionURL` from /v1/user_profiles/{user_profile_id}/action_urls, and the call lives on a nested resource: `client.beta.user_profiles.action_urls.create(user_profile_id, **params)`. An enrollment URL comes back as a `BetaUserProfileEnrollmentURL` from /v1/user_profiles/{user_profile_id}/enrollment_url, and that call sits directly on the user profiles resource: `client.beta.user_profiles.create_enrollment_url(user_profile_id)`.

```python
profiles = client.beta.user_profiles   # client is the SDK client
profiles.action_urls.create(user_profile_id, **params)   # BetaUserProfileActionURL
profiles.create_enrollment_url(user_profile_id)          # BetaUserProfileEnrollmentURL
```